**I want to nudge Claude mid-task with "keep it brief". When is it safe to add that if a web search hasn't run yet?**

Wait until the turn has finished. While a server tool is waiting, any content placed after your `tool_result` blocks ends Claude's turn with that call unresolved, and the Messages API returns a 400 `invalid_request_error`.

Keep continuing the conversation until a response's `stop_reason` is neither `tool_use` nor `pause_turn`. Then add the instruction as a new user message in the same `messages` list. In Python:

```python
if response.stop_reason not in ("tool_use", "pause_turn"):
    messages.append({"role": "assistant", "content": response.content})
    messages.append({"role": "user", "content": "Keep it brief."})
```

For requests that enable Resumable Messages (beta), follow that feature's steps for `tool_use` and `pause_turn` instead.